Pattern 1 in "Retrieve Meeting Details and Subscribe to Events", a guide in the partner-built Zoom plugin for Claude, is server-side webhooks delivered over HTTP. It chains two of the plugin's skills, written as `zoom-rest-api` → `webhooks`. The guide says to use this pattern for account-level event monitoring and for backend processing. It is the first of five patterns that the guide describes.